**Q: I figured the agent files in the standard plugin example carry `name` and `description`, same as its command files. True?**

Only partly. In the standard plugin example of the `plugin-structure` skill (`plugin-dev` plugin, repository `anthropics/claude-plugins-official`), the two agent files, `agents/code-reviewer.md` and `agents/test-generator.md`, use YAML frontmatter with a `description` and a `capabilities` list. Neither shows a `name` field. Markdown sections follow, covering expertise, process and integration with skills. This is the frontmatter of `test-generator.md` in that sample Claude Code plugin:

```markdown
---
description: Generates comprehensive test suites from code analysis
capabilities:
  - Analyze code structure and logic flow
  - Generate unit tests for functions and methods
  - Create integration tests for modules
  - Design edge case and error condition tests
  - Suggest test fixtures and mocks
---
```